**Q: How do I spot Slack channels still running the old Claude after pairing with Claude Tag?**

Go to **Claude's access > Channels** in the Claude Tag admin settings (`claude.ai/admin-settings/claude-tag`) and read the **Changes from defaults** column. Any workspace or channel set to Legacy, the earlier Claude in Slack, shows **legacy Claude in Slack** there.

To fix one, open it, select its **Advanced** tab, and set **Claude Tag version** to **New**. Repeat for each marked row. Pairing defaults every workspace and channel to **New**, so this check is usually quick.

One row needs separate attention: the **Slack** row never shows the marker, so open that page and check its **Advanced** tab directly.